An attempt that did not finish properly is neither averaged in nor hidden on a results page built in addition to `report.html` for an eval hillclimb, where a Claude app is changed and rescored over rounds. The mean score is calculated without it, and the page tallies such attempts right beside that mean. Two categories get this treatment: errored attempts and truncated attempts.